One handler can serve both the `Stop` and `SubagentStop` hook events in the TypeScript Agent SDK, because their inputs overlap. Each provides the boolean `stop_hook_active` and may provide `last_assistant_message`, a `BackgroundTaskSummary[]` in `background_tasks` and a `SessionCronSummary[]` in `session_crons`. The difference is the subagent's details: `agent_id`, `agent_type` and `agent_transcript_path` are declared as required on `SubagentStopHookInput`, whereas `StopHookInput` does not add them.

```typescript
function onStop(input: HookInput) {
  if (input.hook_event_name === "Stop" || input.hook_event_name === "SubagentStop") {
    console.log(input.stop_hook_active, input.last_assistant_message);
  }
  if (input.hook_event_name === "SubagentStop") {
    console.log(input.agent_id, input.agent_transcript_path);
  }
}
```